**Making a memory store from the shell with an API key**

With a key in `$ANTHROPIC_API_KEY`, one shell command sets up a container for agent memories on the Claude API:

```bash
curl https://api.anthropic.com/v1/memory_stores \
    -H 'Content-Type: application/json' \
    -H 'anthropic-version: 2026-10-21' \
    -H 'anthropic-beta: agent-memory-2026-07-22' \
    -H "Authorization: Bearer $ANTHROPIC_API_KEY" \
    -d '{
          "name": "x"
        }'
```

The body holds only `name`, the one required parameter. The `anthropic-beta` line opts in to the beta, and `managed-agents-2026-04-01` is the other accepted value for it. The command calls `POST /v1/memory_stores`, the Create a Memory Store endpoint.